**Q: My team lives on Google Cloud and picked the Anthropic managed way of running Claude models. I'm new to this, so what do I instantiate in the SDK, and will everything in the Claude API work?**

Instantiate `AnthropicGoogleCloud`. It is the SDK client for Claude Models on Google Cloud (Anthropic managed), and it is documented per language together with its credentials and settings. Not everything will work, because some features are unsupported on this platform. List the features your application depends on and check them against the unsupported ones before you commit to a design. You'll find the client setup and the unsupported features at `https://platform.claude.com/docs/en/build-with-claude/claude-models-on-google-cloud/anthropic-managed.md`.